**I've never used Claude before, but I want the paid Pro version. Where do I even start?**

Start by creating a Claude account, because the Pro plan is an upgrade you apply once you are inside that account. Open claude.ai in a web browser. You have two ways in: type your email address and click "Continue with email", or click "Continue with Google" if that applies to you.

After you get into the new account, the Pro upgrade is under Settings > Billing, behind the "Upgrade plan" button. Be aware that creating the account requires a phone number from one of Claude's supported locations, and Pro is only offered to people physically located in one of those places.